The `x-api-key` header carries the credential for the Claude Tag API, a beta available to Claude Enterprise organizations only. Its value must be an Enterprise Admin API key. A request returns `401` in two cases: the header is missing, or the API doesn't recognize the key that was sent. Sending an Enterprise Admin API key in that header is the fix.